**Architecture decision record: model for the order-routing step (Claude Messages API)**

**Context.** Each incoming customer message must end in a call to one of three user-defined tools: `get_order_info`, `send_email` or `create_invoice`. Downstream code parses the tool input without repair logic. We therefore need two guarantees, namely that a tool is called and that its input matches the tool's `input_schema`.

**Mechanism.** The Claude API gives both guarantees through a pair of settings. The request sets `tool_choice` to `{"type": "any"}`, which obliges Claude to call one of the tools, and each tool definition sets `strict: true` (strict tool use). The pair is only available on a model that accepts forced tool use.

**Options considered.**

1. *Claude Opus 5.6 or Claude Opus 5.5.* Rejected. Both return a 400 error for the `any` type and for the `tool` type.
2. *Claude Sonnet 5.6 or 5.5, Claude Fable 5.2 or 5.1, Claude Mythos 5.2 or 5.1.* Rejected for the same 400 error. Adjusting thinking settings does not remove it on any of these eight models, which need an alternative to forced tool use.
3. *Claude Opus 5 (`claude-opus-5`).* It accepts forced tool use.

**Decision.** Option 3, with `any` plus `strict: true`.

**Consequences.**

- The response begins with the `tool_use` block. We are deleting the prompt line that asks Claude to justify its routing first, since a forced call on Claude Opus 5 comes with no explanation ahead of it even on request. Anthropic's testing suggests that performance is not reduced by this.
- The log viewer must not expect a `thinking` block for this step, because Claude skips thinking on a forced call.
- The step cannot use manual extended thinking (`thinking: {type: "enabled"}`), which returns an error with forced tool use.
- Moving this step to any of the eight rejected models requires a redesign.